Since word spread that she is integrating the Claude API into a dog-grooming salon's booking system, the developer has become everyone's help desk. The salon owner wants to talk to Claude himself about a spring promotion and asks her to build him a chat box. Meanwhile, she has a question of her own about the integration and nobody in the shop to ask.

The owner doesn't need a custom chat box, because someone looking to chat with Claude can visit claude.ai (https://claude.ai). For the developer's question there are two channels. She can contact the support team at https://support.claude.com/, or she can ask the Discord community at https://www.anthropic.com/discord. For crafting and testing the booking system's prompts in a browser, she uses the Claude Console at https://platform.claude.com/.